A nonprofit wants to stop all spending by its grant-writing assistant for a while without disconnecting it. Another customer of the same app asks for a limit of $49.50, and a third asks how high a limit can go.

The app uses Linked billing, the beta Claude Platform OAuth feature that bills Claude API requests to each customer's Claude organization, and all three questions concern the app's spend cap, the monthly US dollar limit on what the app can bill. The smallest cap is $0 USD, which refuses every request, so it suits the nonprofit. The Console takes whole dollars only, so the second customer could pick $49 or $50. For the third, there is no practical maximum once the app is live. An Admin or Billing member sets the amount on the Linked platforms page by clicking the app, then **Set spend cap** or **Edit spend cap**.